"Skill chains" is the term that the Zoom plugin's webhooks subscriptions reference uses for workflows combining Zoom webhooks, which are real-time event notifications sent to an endpoint, with calls to the Zoom REST API. According to the reference, the two are commonly used together, and it names three chains: REST API → Webhooks, Webhooks → REST API, and Users API → Webhooks. The plugin is partner-built and is published in Anthropic's `knowledge-work-plugins` repository on GitHub.